**The `ax.axvline` divider in the revenue-by-product chart**

`ax.axvline` is the matplotlib call that the initiating-coverage skill uses to split historical years from projected ones in its revenue-by-product stacked area chart (chart 03, Task 4). The skill comes from the equity-research plugin in Anthropic's `anthropics/financial-services` repository. The divider is a dashed gray vertical line, set at x=2024 in the example. A gray "Projected →" label sits just to its right, near the top of the axis.

```python
ax.axvline(x=2024, color='gray', linestyle='--', linewidth=1, alpha=0.5)
ax.text(2024.2, ax.get_ylim()[1]*0.95, 'Projected →',
        fontsize=9, color='gray', ha='left')
```